**Connector use in Excel, Outlook, PowerPoint and Word**

To compare how often Office Agent sessions used a connector in Excel versus Word, Outlook or PowerPoint, a Claude Enterprise organization reads one distinct-session count per Office product. The count can be off by a small margin (typically below 2%) when the request covers a date range, and it comes back null on aggregated rows that allow no distinct count. The data comes from the Claude API endpoint `GET /v1/organizations/analytics/connectors` (scope `read:analytics`), in the `office_metrics` object, at these paths:

```
office_metrics.excel.distinct_session_connector_used_count
office_metrics.outlook.distinct_session_connector_used_count
office_metrics.powerpoint.distinct_session_connector_used_count
office_metrics.word.distinct_session_connector_used_count
```